**The "more than three times" rule**

Drafting creative briefs, QA-ing media plans, pulling client reporting and summarizing campaign data took up significant parts of the day for staff at one media agency, as Anthropic's case study tells it. The CEO, Dan Gilbert, wanted a single automation rule to cover that work in every part of the company and not only in engineering. The rule was "If you're doing something more than three times, you should try to automate it," and it came from Ben Vincent, CTO of Brainlabs, for the agency's Claude rollout.